# How to declare skills from a directory in an MCP server

The MCP Skills Extension (SEP-2640, created 2026-04-23, status Final) lets a server publish Agent Skills as resources. A skill is a directory that holds at least a `SKILL.md` file of workflow instructions for an agent. The proposal's implementation guidelines, which are recommendations and not normative, ask SDK maintainers to wrap the underlying resource operations in skill-specific terms so that server authors can declare skills ergonomically. The Python below is the proposal's illustration of such a wrapper.

**1. Choose the skill path and point at the directory.** The decorator argument is the skill path, and the function returns the folder to serve.

```python
@server.skill("git-workflow")
def git_workflow():
    return Path("./skills/git-workflow")

@server.skill("acme/billing/refunds")
def refunds():
    return Path("./skills/refunds")
```

**2. Check the resulting URIs.** The first declaration serves `skill://git-workflow/SKILL.md`. The second serves `skill://acme/billing/refunds/SKILL.md`, although its files live in `./skills/refunds`.

**3. Let the SDK do the protocol work.** After registration, the SDK:

- fills in resource metadata from the `SKILL.md` frontmatter
- returns file content for `resources/read`
- answers `skills/get`, and also `skills/list` where the server's skill set is bounded
- computes digests and sizes for each entry from the registered files
- warns when a skill goes over the extension's limits

**4. Adjust older servers.** An implementation that already uses a different `skill://` URI structure has to change to conform. The proposal describes those changes as mechanical, not semantic. It named FastMCP's SkillsProvider as one case, which diverged on URI structure, on metadata mapping and on discovery (a per-skill `_manifest` versus a central index).

SEP-2640 is preserved as a historical record of the accepted design, and the current MCP specification holds the authoritative requirements.